**Q: I've been reading `actor` on the provisioning "link enabled" event as the person who supplied the credential, but it keeps showing our org owners. Is the data wrong?**

The data is right. On the Compliance API activity `ccr_agent_proxy_provisioning_link_enabled`, the `actor` is the organization owner who enabled the credential, not the teammate who provided it through the agent proxy provisioning link (the one-time link an owner generates).

To find the submitter, go to the prior `ccr_agent_proxy_provisioning_link_submitted` event and read its `actor`. Both activities carry `link_id` and `credential_id`, so you can match them, and one request can fetch the two types:

```
GET /v1/compliance/activities?activity_types[]=ccr_agent_proxy_provisioning_link_submitted&activity_types[]=ccr_agent_proxy_provisioning_link_enabled
```